On an Arm host running self-hosted Claude Managed Agents with Docker Compose, the email test uses the `linux_arm64` directory in place of `linux_amd64`:

```bash
docker compose exec cma-server /opt/cma-server/bin/linux_arm64/cma-server check-mail \
  -config /etc/cma-server/config.yaml -to user@example.com
```

Kubernetes uses another location, `/usr/local/bin/cma-server`, reached through `kubectl -n cma-server exec deployment/cma-server --`, and a values file with `earlierNames: true` can change those names. Both paths lead to the `cma-server` binary and its `check-mail` command.